A manufacturing engineer is curious how the shop-floor map in his production report is made. Is it an uploaded picture with figures laid on top?

In the Claude for Manufacturing artifact style guide, this component is the floor schematic: the plant's floor, redrawn as one inline SVG built in code, with the numbers baked in. Its `viewBox` comes from the layout's `Aspect`. It is set to `width: 100%` inside an `overflow-x: auto` wrapper. The guide's example, with the drawing elided:

```html
<div class="floor-scroll"><svg viewBox="0 0 1600 1000" role="img" aria-label="Fairview floor view">…</svg></div>
```

For the full rules and machine states, the style guide points to the daily-production-report skill's reference file, `../skills/daily-production-report/reference/floor-schematic.md`.